**What a protected MCP server logs and what it keeps apart**

When a request fails, a protected Model Context Protocol (MCP) server should give the client a generic error and record the specifics in its own logs. Four things get stripped from those logs: secrets, authorization codes, tokens, and `Authorization` headers. Client and server credentials are also kept separate. End-user flows must not use the ones the server presents to the authorization server when it asks about a token, known as its introspection credentials.